A business with no connected Shopify or Square storefront has no store product list to supply campaign images. For that case, Anthropic's small-business plugin offers two acceptable confirmations before the posting calendar is built: either a path to product photos on disk, or a brand kit that is live in Canva. Claude is told to confirm one of them by the pre-flight step of the canva-creator skill.